While browsing the database behind the Claude apps gateway, IT administrator Jonas finds the email address of a contractor who last used Claude Code two months ago. He wonders where else people's details are stored and when they disappear.

Two gateway tables contain personally identifiable information (PII). The `principal_emails` table holds each principal's (signed-in identity's) last-seen email, display name, and identity provider (IdP) groups. The `principal_groups` table, present from gateway v2.1.317, records the IdP groups in each principal's tokens, by UTC day.

Both are retained for `admin.identity_retention_days`, default 90, but the count starts differently. For `principal_emails` it runs from the principal's last activity, and for `principal_groups` it runs from the row's day. The contractor's email row is about 60 days into a 90-day window. An active developer's older `principal_groups` rows still age out day by day.